**"Permission to use {tool_name} has been denied." in Claude Managed Agents**

An agent in Claude Managed Agents may get a tool result reading `Permission to use {tool_name} has been denied.`, flagged `is_error: true`, while its session carries on without stopping. This is the result delivered when the server rates a call high-risk and blocks the tool from executing. The client has no way to reverse that decision. It is the "denied" outcome of `auto`, the permission policy that puts each tool call through a server evaluation.